For a golf coaching app on Windows, Declan wants to run his own analysis on every picture of a student's swing before showing it. Having Zoom paint the video for him would leave him nothing to work on.

The Zoom Video SDK for Windows has a self-rendered path for this, the Raw Data Pipe. Declan calls `GetVideoPipe()` on the user to get an `IZoomVideoSDKRawDataPipe`, then calls `subscribe(resolution, delegate)`:

```cpp
user->GetVideoPipe()->subscribe(res, delegate);
```

The delegate is his own `IZoomVideoSDKRawDataPipeDelegate`, which receives `onRawDataFrameReceived(YUVRawDataI420*)`. From there he must convert YUV to RGB and render the frame himself.

According to the Zoom plugin's guide in anthropics/knowledge-work-plugins, this path gives full control over frames, so he can process, filter or record them. The guide recommends it for custom effects, AI processing and recording.